The Flow-to-App-Type Guardrail is the last step of the OAuth 5-Minute Preflight Runbook in the partner-built Zoom plugin for Claude. It says that using the `account_credentials` grant requires an app that supports the S2S flow, and using `authorization_code` requires an app and redirect configuration that support user consent. If auth appears valid but the Zoom API call fails, it directs a check of app type, scope level and account ownership assumptions.